Suppose a ten-turn Claude API conversation runs on a model with preserved thinking, and the application rewrites history exactly once, at turn 3. That is one break, meaning one edit that invalidates the reasoning recorded after it. Because invalid thinking blocks are replayed on later requests, eight of the responses still report drops. A dashboard that adds up those reports request by request overstates the problem. The reports are the `input_transformations` entries seen in `drop_block` mode, which discards mismatched blocks and lets the request continue.